A graduate student in urban planning sees an unfamiliar company name while browsing the Claude marketplace. Before mentioning it to his supervisor, he wants to know what kind of business it is and whether it sells one scraping tool or many.

The name is Apify, and its Claude marketplace listing answers in one sentence: "Apify is the world's largest marketplace of tools for web scraping, crawling, data extraction, and web automation." So Apify is presented as a marketplace that holds many tools across four kinds of work: scraping, crawling, data extraction and web automation. The same listing puts the number of scrapers, crawlers and automations on Apify Store in the thousands.

When he writes to his supervisor, he attributes "world's largest" to the listing itself, since the page states that claim without giving a comparison with other marketplaces.